To read or replace a Claude Enterprise organization's IP allowlist through the Admin API (beta), a team asks its primary owner for a credential. The owner makes it in claude.ai and must do so within the organization that holds the list, because access is limited to that one organization's allowlist. This credential is called an Enterprise Admin API key.